For an agent to remember a user between sessions, something must store the notes and something must bring them back. The Agent SDK workshop's Python demo for the Claude Agent SDK splits these jobs. Storing is left to the model's choice, so it is a tool, `save_memory`. Recalling happens automatically, with no decision by the model, so it is a hook: a callback that reads the saved notes and places them in the model's context whenever a user message is about to be sent. That hook is registered on the `UserPromptSubmit` event.